Downloading Anthropic's file of qualifying companies worked with no header setup, so the developer of an energy-audit app wrote the flagging call the same way. It fails with a `400`.

The SDK and CLI send the beta automatically for eligibility list requests, but marking a user profile as eligible for zero data retention (ZDR) means calling the beta method and passing the beta explicitly. The `anthropic-beta` header must carry `platform-efs-attestation-2026-11-05` and no beta whose name starts with `user-profiles-`.

In the Python SDK, with both IDs replaced by the app's own:

```python
client = anthropic.Anthropic()

profile = client.beta.user_profiles.update(
    "uprof_011CZkZCu8hGbp5mYRQgUmz9",
    policy_attestations={
        "efs_edc_20261119": {
            "type": "list",
            "eligibility_list_id": "elst_011CZkZEw1jJdr7oATSiWoB2",
        },
    },
    betas=["platform-efs-attestation-2026-11-05"],
)
```

The `uprof_` value is the end customer's user profile ID, and the `elst_` value is the list version they were matched against.